**One place to clean up every admin key?**

**Q:** We run both a Claude Console organization and a Claude Enterprise organization, and I've just replaced the admin key in each. I assumed the Console lists all Anthropic keys, so I'd delete both old ones there. Correct?

**A:** That assumption doesn't hold. The place to delete an old Admin API key follows from its kind. Your Console Admin API key is removed in the Claude Console, on the Admin keys page at https://platform.claude.com/keys/admin-keys. Your Enterprise Admin API key is removed in claude.ai, on the API settings page at https://claude.ai/admin-settings/api-access.

Expect two visits, one per site. Before each deletion, confirm that the program using that organization's new key is making successful calls.